`zoomSdk.drawImage` receives its overlays as `imageData` built on an HTML canvas in the Zoom plugin's camera mode examples (Anthropic's knowledge-work-plugins repository). The sample `createBrandedFrame` clears a 1280x720 canvas with `clearRect`, so the camera shows through the transparent center, and then adds a semi-transparent bottom bar and a border. A second sample, `drawNameTag`, uses a small canvas placed at chosen x/y coordinates.

```javascript
const canvas = document.createElement('canvas');
canvas.width = 1280;
canvas.height = 720;
const ctx = canvas.getContext('2d');
ctx.clearRect(0, 0, 1280, 720);
ctx.fillStyle = 'rgba(0, 0, 0, 0.7)';
ctx.fillRect(0, 660, 1280, 60);
ctx.strokeStyle = '#2d8cff';
ctx.lineWidth = 4;
ctx.strokeRect(2, 2, 1276, 716);
```